Before a veterinary clinic links its social accounts to Claude, the practice manager asks a simple question: is the tool that does the linking an official product of Instagram, TikTok or Google, or approved by them?

The Claude marketplace listing for Windsor.ai for Social Media answers this directly. It states: "Windsor.ai is independent and not affiliated with or endorsed by connected platforms." The connected platforms are Instagram, Facebook, TikTok, YouTube, LinkedIn, Threads and Google Business Profile. The connector reads reports from accounts on those platforms and makes changes to them, such as publishing posts or replying to reviews, but by Windsor.ai's own statement it has neither an affiliation with them nor their endorsement. The manager can therefore describe Windsor.ai to the clinic's owner as an independent company.